# How to fetch raw reads and build a samplesheet with `sra_geo_fetch.py`

The nextflow-development skill in Anthropic's bio-research plugin (knowledge-work-plugins repository) includes a script, `scripts/sra_geo_fetch.py`, that takes a public NCBI GEO study and prepares its raw sequencing data for nf-core pipelines. Two subcommands do most of the work.

**1. Download the FASTQ files.** FASTQ files hold the study's raw sequencing reads. Pass the study's GEO ID and a destination folder:

```bash
python scripts/sra_geo_fetch.py download <GEO_ID> -o <OUTPUT_DIR>
```

The files come from ENA, which the skill's GEO/SRA acquisition guide says is faster than SRA. The options are:

- `-o, --output`: the output directory, which is required
- `-i, --interactive`: choose a sample group from a menu
- `-s, --subset`: filter by data type, for example "RNA-Seq:PAIRED"
- `-p, --parallel`: number of parallel downloads, default 4
- `-t, --timeout`: download timeout in seconds, default 600

**2. Recover from an interruption.** If the transfer stops partway, run the same command again. Files that already exist are skipped automatically, so the download resumes.

**3. Write the samplesheet.** The samplesheet is the CSV file that an nf-core pipeline takes as input:

```bash
python scripts/sra_geo_fetch.py samplesheet <GEO_ID> \
    --fastq-dir <FASTQ_DIR> \
    -o samplesheet.csv
```

Here `-f, --fastq-dir` is required and points to the folder of downloaded FASTQ files. The `-o, --output` path defaults to samplesheet.csv. The target pipeline can be named with `-p, --pipeline`, and it is auto-detected when left unspecified. Note that `-p` means parallel downloads under `download` but target pipeline under `samplesheet`.